A fit check takes a latency idea, such as caching or a smaller model, and tests it against the Claude API code in question. It asks two things: whether the idea suits this code, and what it can break. It also looks at where the time goes. When the wait sits in a part of the task that the idea cannot reach, a different lever that does reach that part is needed.